**Q: I audit the tool list my Claude Agent SDK sessions start with. Will turning on schema-validated output change that list?**

Yes. With structured outputs enabled, meaning `outputFormat` is set in TypeScript or `output_format` is set in Python, the system init message includes `StructuredOutput` in its `tools` array.

The entry doesn't come from your own tool definitions. Claude Code adds the `StructuredOutput` tool to the session, and the agent calls it to return an answer for your JSON Schema. If your audit compares the init message's `tools` array with a list of expected names, include `StructuredOutput` in that list for sessions that set an output format.